**`~/.claude/feedback-bundles/` and surveys under Claude apps gateway**

`~/.claude/feedback-bundles/` is the local directory where the Claude Code CLI writes a file when a developer signed in to Claude apps gateway chooses Yes on a survey's transcript-share prompt. The file is written in place of an upload to Anthropic. Survey ratings aren't sent either: while signed in to a gateway, the CLI disables the Anthropic-bound rating upload together with its analytics streams.